**The required Claude Approvals check: remove it before turning Approvals off**

The **Claude Approvals** check reports on a GitHub pull request who still has to approve, and a repository can list it as a required check. Stop requiring it before you turn Approvals off. In GitHub, remove **Claude Approvals** from the required checks of each branch protection rule and each ruleset. This is the second step of the shutdown, after you check how GitHub treats stale approvals.